**Reloading plugins outside the interactive Claude Code terminal**

Users of the desktop app, the Agent SDK, or non-interactive mode with `-p` can reload their active plugins starting with Claude Code v2.1.260. The command is the same one used in the terminal, `/reload-plugins`. In these settings, plugin MCP server changes are not applied by the reload, and the command executes only when the input was typed directly into the session.